Duplicate entries, mismatched naming conventions and data in mixed formats all need standardizing, and that is one of five time-consuming jobs Claude can take over. Another is pulling figures together from PDFs, websites and spreadsheets. A third is changing format, for instance turning a PDF into a spreadsheet or text into slides. The last two are repetitive formulas, like rebuilding the same financial model structure each time, and producing related documents that share consistent data. All five fall under the Claude app's file creation feature.